A platform engineer at a publishing house, Tomasz, is writing a job that adds new imprint names to the labels available for Claude projects. Before coding, he has to tell the organization's administrator which credential to issue him.

The job will call the Add Project Tag Value endpoint, `POST /v1/organizations/apps/project_tag_keys/{project_tag_key_id}/values`, which adds a value to a project tag key's list. The credential it accepts is an organization-level Admin API key that has the `write:project_tags` scope. Tomasz's request to the administrator therefore names three things: an Admin API key, at the organization level, carrying `write:project_tags`. The key goes in the `Authorization` header:

```bash
-H "Authorization: Bearer $ANTHROPIC_API_KEY"
```

Having the right key is one condition among several. The Admin API for project tags is in beta for eligible Claude Enterprise organizations, and each request needs `anthropic-beta: ce-project-tags-2026-10-09` as well.